**To get started quickly I put a wildcard in my Anthropic federation rule for GitHub Actions. Who could obtain a Claude token with it?**

```json
"subject_prefix": "repo:your-org/*"
```

More people than you intended. In Workload Identity Federation (WIF), the rule's `match` block decides which workflow runs may exchange a GitHub identity token for an Anthropic access token. That prefix alone matches every repository in your GitHub organization. With no `ref` constraint, it also matches `pull_request` runs triggered from forks, so anyone able to open a pull request against a matching repository could obtain a federated Anthropic token.

Tighten `match` to the narrowest scope that fits the workload. For example, name a single repository with `repo:your-org/your-repo:*` and add `"ref": "refs/heads/main"` under `claims` so that pull-request runs stop matching.